**My agent never leaves the web, but right now it stares at screenshots of an entire desktop just to get through a few sites. That feels roundabout. Does Anthropic have something more direct?**

It does. For an agent that only needs the web, Anthropic's browser use tool, `browser_toolset_20260801`, lets the agent read a page directly instead of working from pictures of a whole desktop. It operates in the viewport of a browser that your application hosts, where it reads the accessibility tree, elements, forms and tabs. Screenshot-and-click control is still part of the toolset, so direct reading comes in addition to it. The condition to check is the one you already meet: the agent's work stays on the web.